A Mac developer building a native photo-editing app can get Claude Code to change his source files, but afterwards he still has to launch the app himself and click through the menus to see the result. He wants Claude to handle the part that happens on screen. Computer use is the Claude Code feature for that: it lets Claude open apps and control the screen on macOS. It requires a supported plan, and it is offered in two places, the Claude Code CLI on macOS and Claude Code Desktop, the graphical app. With it, Claude can open his app and operate its interface. For tasks that happen on websites, Claude Code has a separate Chrome integration that controls the browser with his logged-in sessions.